Rewriting a marina's berth-booking assistant from Python into Go goes smoothly until the check that decides which agent actions need the harbormaster's sign-off. The compiler doesn't recognize the field that the Python version read.

The field is `evaluated_permission`, found on tool calls in Claude Managed Agents (beta, header `managed-agents-2026-04-01`). Its value `ask` marks a call for your client to answer. The SDKs spell the name in their own style: `evaluatedPermission` in Java and PHP, and `EvaluatedPermission` in C# and Go. The Go port therefore reads `EvaluatedPermission`.

The logic carries over unchanged. When a subagent's tool call event arrives on the primary stream (`/v1/sessions/{session_id}/events/stream`) with the value `ask`, send a `user.tool_confirmation` for it. Answering at that moment avoids the 400 error that confirming a call before its event arrives can return.